**How long does a lagging install keep working after its CA is retired?**

It gets no extra time. Picture a Claude Enterprise MCP tunnel with three Docker Compose hosts, one of which never received a server certificate from the new certificate authority (CA). The moment an Owner revokes the old CA, requests on that host start failing. Waiting doesn't repair it. Service returns only if the CA is added back by an Owner or is replaced on that install. This immediate cutoff is how CA revocation works on every install that depends on the revoked CA.